# Review of a firewall change for Claude Desktop on 3P

The change covers Windows x64 laptops and Macs with Apple silicon that run Claude Desktop on third-party (3P). A few laptops still have a version earlier than 19.9903.0. The draft assumes that every host uses port 443:

```
ocsp.digicert.com      443
github.com             443
archive.ubuntu.com     443
security.ubuntu.com    443
```

**Line 1: wrong port and two missing hosts.** Windows contacts DigiCert to learn whether the certificates that signed Claude Desktop are revoked, for instance during installation of the `.msix` package. The app's Windows service prompts the same check while the app is closed. This traffic is HTTP on port 80, and it also goes to `crl3.digicert.com` and `crl4.digicert.com`.

**Line 2: covers only some plugin updates.** Claude Code picks the connection from the address of the marketplace or plugin. An `https://` address uses HTTPS, and a `git@` address uses SSH on port 22. Our marketplace lists one plugin by nothing more than its GitHub `owner/repo` name, and such a plugin updates over SSH alone. Add port 22 to `github.com`, and confirm that devices have SSH set up for GitHub.

**Lines 3 and 4: right for current x64 devices only.** The virtual machine that runs the shell commands of tasks checks for operating system security updates about daily while it runs. On Arm devices, including the Macs, it uses `ports.ubuntu.com` on port 443, which the draft lacks.

**Older laptops.** Before 19.9903.0, the virtual machine reaches the Ubuntu hosts over HTTP on port 80. Before 19.28495.1, it also checks `deb.nodesource.com` over HTTPS, port 443, for the Node.js package list. Add both rules for those laptops.